A field table alone does not make it obvious to a reader when the shapes on the two sides of a handoff between skills fail to match, but a worked example does. For that reason the Claude for Manufacturing plugin in anthropics/claude-plugins-official asks anyone adding a handoff contract to include a worked example, alongside three things specified for every field: its type, its source and its missing behavior, meaning how the consumer acts when the field is absent.